Claude Code setup consists of two steps. The first is to install Claude Code, Anthropic's terminal-based coding assistant, by following Step 1 of the Claude Code quickstart. The second is to start the program and log in, which is done by running this command in the terminal:

```
claude
```

Once both steps are complete, Claude is available in the terminal for coding projects and tasks.